**I've always tidied old messages and stripped thinking blocks before resending a conversation. Fine on Claude Opus 5.6?**

That habit needs to go. When you migrate to Claude Opus 5.6 from Claude Opus 5.5, 5, 4.8, 4.7, 4.6, 4.5, or 4.1, Claude Sonnet 5.5, or Claude Sonnet 5, leave earlier turns unchanged and include every thinking block when you send the conversation back through the Messages API. Teams on Claude Opus 5.5 should make edits to earlier turns one of the first things they look for in their code.

A related rule covers all starting models: when a conversation switches models partway through, continue to send its full history.